On the launch checklist at a warehouse robotics integrator, a single line reads "get Claude reporting access." The service being launched shows both spending totals and a list of individual organization events, and the developer expects one access request to cover it.

That line should be two. Spending totals come from an analytics API, either the Claude Enterprise Analytics API or the Claude Code Analytics API. Individual event records come from the Compliance API. The two families use different keys, and each is provisioned separately, so access to one does not set up the other.

For the event list, he needs a key with the `read:compliance_activities` scope, which grants access to the Activity Feed at `GET /v1/compliance/activities`. For the totals, he arranges analytics access on its own and stores that key under a separate name.